**Q: We run Sisense on our own servers. I assume I can click "Add to Claude" on the marketplace page like everyone else?**

No, that button won't work for a self-hosted deployment. The "Add to Claude" option for the Sisense MCP connector works only for Sisense Managed Cloud. Self-hosted Sisense customers take a different route: they add a custom connector in Claude and point it at their own `/mcp` URL. The connector's listing in the Claude marketplace sends self-hosted customers to this page of Sisense's documentation: https://docs.sisense.com/main/SisenseLinux/mcp-connect-ai-agent.htm